**Wrapper scripts and lifecycle hooks behind the Agent Proxy**

A wrapper script or lifecycle hook that starts `claude` on a Claude Code self-hosted runner has one specific duty when the runner uses the self-hosted Agent Proxy (public beta): it must pass through the environment variables that the runner gives it. If it drops them, the runner's sessions can skip the proxy and connect directly, and no error reports the problem.